`YUVRawDataI420` is a single video frame in YUV420 (I420) format in the Zoom Video SDK for Windows. According to the Zoom plugin's Windows API reference, its pixel data sits in three planes, each returned as `char*`: `GetYBuffer()` for luminance, and `GetUBuffer()` and `GetVBuffer()` for chrominance. `GetStreamWidth()` and `GetStreamHeight()` give the frame size as `unsigned int`, `GetRotation()` gives 0, 90, 180 or 270, and `GetTimeStamp()` gives the frame timestamp as `unsigned long long`. Reference counting is done with `CanAddRef()`, `AddRef()` and `Release()`.